**When Remote Control turns off a second time after an account change**

Remote Control in Claude Code can switch off again right after you restart it under a different claude.ai account or organization. The sequence is that you run `/remote-control` in the terminal session, send a message, and a dialog appears. Getting connected takes two steps in order: respond to the dialog in the terminal, then repeat `/remote-control`. The dialog responsible is the one that says "This session belongs to another account".